**Q: Agent calls a custom tool I have no handler for. Just ignore it?**

Answer it with an error instead. A Claude Managed Agents session that idles with `requires_action` stays paused until your application responds to the custom-tool call, so silence leaves the run waiting. The Python gate loop in the Claude Cookbook's MongoDB Atlas fraud-review example looks up the tool name in its `handlers` dict and falls back to an error result:

```python
handler = handlers.get(call.name)
result = (
    handler(call.input) if handler else {"error": f"unknown tool {call.name}"}
)
send(event_id, result)
```

`call` is the `agent.custom_tool_use` event and `event_id` is its ID. The `send` helper posts the error dict as a `user.custom_tool_result` event, the same way that it posts a normal handler's output.